The customize skill in Anthropic's litigation-legal plugin (claude-for-legal repository) tells Claude to flag guardrail degradation. It describes four protections as load-bearing and says not to remove them: the FRE 408 / privilege gate on `/demand-draft`, the privilege header on matter outputs, source attribution tags, and `[verify]` tags on cited authorities. Two further items are also called load-bearing: the `[review]` flag and the "do not file without attorney review" framing.